**Things you point to instead of things you create**

A Claude Managed Agents application on the Claude API works with environments, skills and files through APIs dedicated to each. The beta on Amazon Bedrock, which AWS operates and bills, has none of these three: there is no environments API, no Skills API and no Files API. An application on Amazon Bedrock refers instead to resources in AWS or in the sandbox, the place where the agent's built-in tools run.

*Environments.* A new session's `environment_id` holds an Amazon Resource Name (ARN). The ARN of an Amazon Bedrock AgentCore Runtime, or of one of its endpoints, places the tools in your AWS account. The self-hosted environment ARN of your Amazon Bedrock project places them on your own machine.

*Skills.* A skill is a folder. It can sit in the sandbox, and it can sit in Amazon S3 when the sandbox is AgentCore Runtime. No prebuilt skills are offered, so every skill that the agent uses is a folder that you supply.

*Files.* The request that creates a session names files and folders in the sandbox. Naming files and folders in Amazon S3 buckets is possible only with AgentCore Runtime.

*MCP servers.* The same pattern extends to MCP tools. The agent identifies an Amazon Bedrock AgentCore Gateway by its ARN where other guides would give a server URL. The gateway keeps the credentials for its tools and decides what the tools are called. Because the gateway can gain tools after the agent is defined, the MCP toolset's permission policy covers those later tools as well. If that policy is `auto`, a newly added tool can run without anyone approving the call.